**Q: Do Claude's own replies get cached in a multi-turn chat, or only what I send it?**

A: Assistant turns are cacheable too. Claude prompt caching on the Messages API covers most blocks in a request, whether automatic caching picks them up (one top-level `cache_control` field) or you mark a block with `cache_control` yourself. The cacheable blocks are:

- Tool definitions in the `tools` array
- Content blocks in the `system` array
- Text blocks in `messages.content`, in user and assistant turns
- Tool use and tool result blocks in `messages.content`, in user and assistant turns
- Images and documents in `messages.content`, in user turns

Earlier assistant text that you send back as history is therefore eligible, along with the tool calls it made and the results you returned.